**Does a matching digest mean the skill is safe?**

*Our host checks every MCP skill file's SHA-256 against the listing. I've been telling my team that this protects us from malicious skills and tampering in transit. Right?*

That overstates it. SEP-2640, the MCP Skills Extension proposal (created 2026-04-23, status Final), says hosts MUST NOT treat a digest match as a security boundary. The digests are unsigned, and the server that supplies the content also supplies them. A match proves that the listing and the content are consistent with each other, not that either one is trustworthy. Tampering in transit isn't ruled out either: any intermediary on the path, such as a gateway, can rewrite the listing and the content together. Keep verifying, since hosts are required to, but don't present it as protection.